The clinical-trial-protocol skill's template hepatic toxicity table, in Anthropic's anthropics/healthcare repository, grades results against ULN, the upper limit of normal. ALT/AST elevation at Grade 3 (>5-20× ULN) or Grade 4 (>20× ULN) is held until ≤2.5× ULN or baseline. Grade 3 loses one dose level only if recovery takes more than 14 days, while Grade 4 always does. Grade 3 bilirubin (>3-10× ULN) is held until ≤1.5× ULN and then reduced one level. Grade 4 bilirubin (>10× ULN) and drug-induced hepatitis (ALT/AST >3× ULN AND bilirubin >2× ULN) require permanent discontinuation. Generated protocols are preliminary only.